The Priority Tier commitment fee is not part of the data in Claude Platform's Usage and Cost Analytics API (beta). Requests made under such a commitment do appear on `/v1/organizations/analytics/usage`, labeled `service_tier: "priority"`, yet they contribute zero token cost on `/v1/organizations/analytics/cost`. Among the legacy Admin API reports, `cost_report` likewise leaves out Priority Tier costs, which sets it apart from `usage_report/messages`.